Pass rates rose by roughly 7 to 10 percentage points in Anthropic's testing on tasks where an Opus executor had been consulting its advisor model too rarely. The same change made Opus consult needlessly when a task's first action required no planning, and across a mixed workload the outcome was roughly flat. The change was a close variant of the Opus checkpoint system prompt block for the Claude API's advisor tool (beta), measured before its Hard rule exempted read-only commands. Add that block only where under-calling has been observed.